A chief of staff is drafting a memo on whether AI tools should go to the whole company or just to engineers. He wants testimony from an executive whose firm gave them to everyone.

Workato's Chief Technology Officer, Adam Seligman, addressed this in Anthropic's case study on Workato, a company that connects AI agents to enterprise applications. He said: "Claude Sonnet and Claude Code have really changed the way every employee works, from more seamlessly engaging customers to how we deliver new products." The statement names two Anthropic products, the Claude Sonnet model and Claude Code, and spans customer-facing work as well as product delivery. It is Seligman's description of his own company, where employee adoption of Claude rose by more than 700% after Workato connected it to internal systems through MCP.